Kofi, a graduate student on Claude Pro, is happy for most of his chats to help improve Claude. For one conversation about a surprise proposal, though, he wants it left out. His workaround so far has been switching his setting off, chatting, then switching it back on.

An incognito chat does this without the toggling. On Claude's consumer plans (Free, Pro and Max), incognito chats are not used to improve Claude, even when Model Improvement is enabled in the privacy settings. Model Improvement is the setting that allows chats to be used to make Claude better, so Kofi can leave it on and hold this one conversation in an incognito chat. Anthropic notes a caveat: conversations flagged by its safety classifiers may still be used to improve internal trust and safety models, detect harmful content, enforce policies, or advance safety research.